Fundraise Up for Organizations is a Claude marketplace plugin that gives an AI assistant access to an organization's fundraising data. Fundraise Up's listing names several analyses that it supports. Users can compare giving across periods, discover their top supporters, and track recurring giving and retention. They can also see which campaigns, countries and traffic sources drive donations.